Without an SDK, sending a message to Claude over HTTP takes a credential, a version and a content type, each in its own header. The Developer API key goes after `Bearer`, the version value is `2026-10-21`, and the content type is `application/json`. Put together, they form this Messages request:

```http
POST /v1/messages
Authorization: Bearer YOUR_API_KEY
anthropic-version: 2026-10-21
content-type: application/json
```

Organization-scoped keys need one more header, `anthropic-workspace-id`.